Kwame builds websites on his own and watches his spending. He hesitates over the cloud review command because he doesn't know whether pressing Enter commits him to a charge, or whether his session will lock up while the review runs.

Ultrareview, the research preview that Claude Code starts with `/code-review ultra`, asks first. In an interactive terminal session, Claude Code shows a confirmation dialog before launching. The dialog lists the review scope and either the remaining free runs or the estimated cost. When the target is a branch, the scope includes the file and line count, so Kwame can see how big the change under review is.

Once he confirms, the review continues in the background and he can keep using the same session, for example to start on his next task. Because this is a research preview, pricing may change based on feedback.